**Just connected Paxton Legal Research to Claude and I'm staring at a blank prompt. How should I approach my first question?**

Paxton's listing for the connector suggests a sequence. Begin with a jurisdiction and a specific question. Next, ask Claude to find the relevant authorities and to read the passages that support them. Ask it as well to separate holdings from arguments or quoted material, so that a line in an opinion is labeled for what it is. The last step belongs to you: follow the citations that Paxton Legal Research returns and review each source yourself. A first prompt might name one state, pose one narrow question about its law, and request the authorities with holdings marked apart from arguments and quotations.